**The content delivery network's view of MCP tunnel traffic in Claude Enterprise**

Anthropic's content delivery network (CDN) takes part in two of the three hops that data makes when a member of a Claude Enterprise organization uses an MCP server through an MCP tunnel. What the CDN can see differs sharply between the two.

On the first hop, from the member's app to Anthropic, tool arguments and results move through the CDN just as any Claude request or response does. The tunnel adds nothing here. The CDN can read those arguments and results, along with any credential that you send to Anthropic, for example an OAuth client secret or a token for your MCP server.

On the second hop, the request leaves Anthropic, crosses the CDN again, and arrives at your proxy over the connection that your tunnel client opened. A TLS session from Anthropic to the proxy covers this stretch and no other. A system that merely forwards or logs the traffic, the CDN included, can't read the MCP requests or their credentials there, and a fault in routing can't deliver them to a different customer's proxy. Such a system can, however, discard traffic.

The third hop lies inside your network, where the proxy decrypts each request and sends it along a route to the MCP server.

All of this describes a CDN that behaves as a passive carrier. A compromised CDN is a different adversary. It can capture the tunnel's two tokens, the connect token and the setup token, as they pass through, or it can take over the claude.ai session of an Owner. The TLS session doesn't prevent it from then adding a certificate authority of its own and receiving your requests.